Priya, a backend developer, gets a chat message from a coworker: "Grab deploy-helper, it lives in our team's plugin catalog." She has never connected that catalog to Claude Code and assumes she must register it first and install afterward.

One command covers both jobs. In Claude Code, a catalog of plugins is called a marketplace, and the `--marketplace` flag on the install command names the source of a marketplace that hasn't been added yet. The source accepts the same forms as `/plugin marketplace add`, such as GitHub `owner/repo`, a git URL, or a local path. Priya writes the plugin name alone, with no `@marketplace` suffix.

In a session (Claude Code v2.1.275 or later):

```text
/plugin install deploy-helper --marketplace your-org/plugins
```

From the shell (v2.1.292 or later):

```bash
claude plugin install deploy-helper --marketplace your-org/plugins
```